**Which fields can I count on in the MCP Inspector CLI's JSON error?**

*I'm writing a parser for the error line that the CLI puts on stderr. What's guaranteed and what's optional?*

Two fields are always in the envelope, the JSON line written on any non-zero exit: `code` and `message`. `code` is a stable name for the failure. Values include `usage`, `auth_required`, `unreachable`, `tool_is_error`, `no_app`, `schema_unportable` and the catch-all `error`, among others, so have your parser accept names it hasn't seen.

Three more fields appear only when known:

- `cause`: the underlying error, such as a DNS failure
- `status`: the HTTP status
- `url`: the URL involved, with query-string secrets redacted

All of these sit inside a top-level `error` object.